**The setup component's identity in the MCP tunnel Helm chart**

When MCP tunnels on Claude Platform (research preview) are deployed by Helm with programmatic access, a setup component talks to the Tunnels API. It authenticates through Workload Identity Federation, which means that there is no API token to revoke after it runs.

The identity it presents is, by default, a Kubernetes ServiceAccount token that the chart projects for it. A cluster that uses a different identity provider, such as SPIFFE, Vault or a cloud-SDK sidecar, can supply its own OIDC token. The token is mounted through `setup.extraVolumes` and `setup.extraVolumeMounts`, and `api.wif.tokenFile` is set to the mount path. The chart then sets the environment variable `ANTHROPIC_IDENTITY_TOKEN_FILE` to that path, which is where the setup component reads the token.

The component also depends on a federation rule in the Claude Console. Anyone upgrading from chart 1.x must change that rule's scope from `org:manage_tunnels` to `workspace:manage_tunnels`. The same upgrade relocates the tunnel ID: chart 2.0.0 reads it from `tunnel.id`, so the `tnl_...` value moves there and `api.wif.tunnelId` is removed from `values.yaml` beforehand. An unset `tunnel.id` is safe, because a re-run reuses the ID held in the `mcp-tunnel` Secret, although stating it keeps the values file accurate.

An upgrade does not re-run the setup component unless it is forced. Token rotation therefore takes two actions: raise `tunnel.tokenVersion` in `values.yaml`, then force the run.

```bash
helm upgrade mcp-tunnel \
  oci://us-docker.pkg.dev/anthropic-public-registry/charts/mcp-tunnel \
  --version 2.1.0 \
  -n mcp-tunnel \
  -f values.yaml \
  --set setup.force=true
```